Taskaid's connector for Claude covers both creating tasks and changing them afterwards. In Taskaid, a personal workspace for task management and day planning, Claude can make a new task and then apply any of seven kinds of update: rename it, edit its note, schedule it, set a reminder, move it between lists, star it or mark it done. These actions are available once the user has connected Taskaid.